What happens to compliance when an organization's own key on Claude Platform can't be used? The organization can still maintain it, because certain data never depended on that key. Telemetry network traffic (OpenTelemetry, for example), the Activity Feed, and audit logs are held under Anthropic's key, and CMEK, the customer-managed encryption keys feature, excludes them for this purpose.